You might add a bare `Bash` ask rule in Claude Code, meaning a permission rule that requests a prompt and has no `Bash(...)` pattern, and still see sandboxed commands run without one. Commands inside the sandbox can skip such a rule in sessions that are in neither plan mode nor auto mode, the two exceptions. The setting behind this is `sandbox.autoAllowBashIfSandboxed`, which approves most sandboxed Bash commands without prompting when it is `true`.